**How to review a Zoom Contact Center iOS app against the Zoom plugin's guardrails**

The `contact-center/ios` skill, part of the partner-built Zoom plugin in Anthropic's `anthropics/knowledge-work-plugins` repository, sets four "hard guardrails" for apps built on the Zoom Contact Center SDK for iOS. A reviewer can check them one at a time.

1. Find where the app sets `ZoomCCContext`, the SDK's context type. The skill requires this to happen before channel operations.
2. Look at how each channel is initialized. The skill's instruction is "Use item-based initialization for channels."
3. Confirm that the app forwards its lifecycle calls to the SDK. Four are named: `appDidBecomeActive`, `appDidEnterBackgroud`, `appWillResignActive` and `appWillTerminate`. The second name appears in the skill with exactly that spelling, without the "n" of "Background".
4. Trace the code that handles the rejoin URL. The skill says that this handling must stay connected to the video service path.

When a check raises questions, the skill links to supporting files that sit alongside it. These are `concepts/sdk-lifecycle.md`, `examples/service-patterns.md`, `references/ios-reference-map.md` and `troubleshooting/common-issues.md`. Under its operations heading the skill also points to `RUNBOOK.md`, which it describes as a 5-minute preflight and debugging checklist.